**Q: My understanding is that streaming on Claude's Messages API only carries plain text, so it's no use once tools or extended thinking are involved. Right?**

That's mistaken: text is just one kind of streamed content. When you stream a Messages API response, it arrives incrementally over server-sent events, and the incremental pieces are called deltas. The stream includes text deltas, tool use deltas and extended thinking deltas. An application that works with tools or extended thinking can therefore receive that content piece by piece too, and process it on arrival instead of holding off until the complete response exists. Implementation details are at https://platform.claude.com/docs/en/build-with-claude/streaming.